**Unpacked a new self-hosted Claude Managed Agents release and there's an `operator-guide.md` in the archive. Worth keeping? What's it for?**

Keep it. Every release archive of self-hosted Claude Managed Agents ships with `operator-guide.md`, an operator guide written for that particular version. A good use is to have Claude read the file. With the guide read, Claude can help you configure your server, help you run it, and help you write code that connects to it. Because you install each release yourself and each archive carries the guide for its own version, give Claude the copy from the release you are running.